**The `claude-fable-5-2` model name and its rate limit**

`claude-fable-5-2` is the model name for Claude Fable 5.2, and it replaces `claude-fable-5` when Messages API code migrates from Claude Fable 5. In Python:

```python
model = "claude-fable-5"  # Before
model = "claude-fable-5-2"  # After
```

The new model has a rate limit of its own. Claude Fable 5.1 and Claude Fable 5 share one limit, and Claude Fable 5.2 is not part of it. Check your rate limits before sending production traffic to the new name.